The **Config** page in Claude for Government holds an organization's Claude Code settings, and it provides a way to test that those settings arrive. Under Claude Code on that page, change one visible setting for a test organization. Then start a new Claude Code session as a member of that organization and confirm that the change took effect. This check belongs to the single-device trial before a wider rollout of the command-line tool, which is in early access in Claude for Government.